# Meeting minutes: tools for a newsroom background assistant

**Purpose.** Choose Claude API tools for an assistant on `claude-opus-5-6` that prepares background notes for reporters. The team sorted each candidate into a server tool, which Anthropic's infrastructure runs with no handler code in our application, or a client tool, whose calls we execute.

**Item 1: recent events.** Reporters ask about stories newer than the model's knowledge cutoff and need to see where each claim came from. Agreed on the web search tool, which returns cited sources. Priya shared the request, written with the Python SDK:

```python
client = anthropic.Anthropic()
response = client.messages.create(
    model="claude-opus-5-6",
    max_tokens=4096,
    tools=[{"type": "web_search_20260209", "name": "web_search"}],
    messages=[{"role": "user", "content": "What is the latest on the Mars rover?"}],
)
print(response.content)
```

**Item 2: named documents.** When an editor points to a particular page or PDF report, the whole text is needed. Agreed on the web fetch tool, also run by Anthropic.

**Item 3: election figures.** Analysis and output files go to the code execution tool, a server tool whose sandboxed container runs Python and Bash.

**Item 4: difficult questions.** Marco raised the advisor tool, through which a faster executor model consults a higher-intelligence advisor model in the middle of generation. It needs no handler either. Deferred, along with the other two server tools, tool search and the MCP connector.

**Item 5: ongoing stories.** Notes must survive between conversations. The memory tool stores and retrieves them in files we control. Anthropic publishes its schema, but it is a client tool, so we run each call and send back the `tool_result`.

**Caveat recorded.** Server tool results normally arrive directly. The exception is a server tool called in the same group of parallel calls as a client tool, which can apply once memory is added.

**Action.** Marco writes the memory handler.